A developer comparing versions of a voice-ordering assistant for a pizza chain opens the eval report and spots two oddities on the chart. One axis label reads `6.838607594936709`, and the slowest version is coloured as though it won.

Both are known checks for the Summary chart in the full report viewer of the claude-api skill's `/claude-api build-eval` workflow. The y-axis ticks should be short, readable numbers, and a long decimal like that one means a formatter is missing.

The colouring problem concerns direction. Latency, cost and error rate are lower-is-better metrics and have to read that way. When the chart or colour scale implies that higher is better for them, a reader's first impression is backwards. Rendering problems like these are fixed in `_state.json` or the runner script's `grade` output, after which she rebuilds `report.html`.